When a student names a bar jurisdiction but no target date, or lists a class without its exam format, the profile has a gap that could otherwise wait until a re-interview with the `--redo` flag. Claude is told to offer to fill such gaps on the spot. It is also told to confirm final values for details that shifted during the conversation: professor names, class abbreviations and dates. Both checks are part of the re-read that precedes writing the config in the `cold-start-interview` skill of Anthropic's law-student plugin, found in the claude-for-legal repository.